**Worked example: finding a calendar slot from a Slack channel with Claude Tag**

Dana has Google Calendar connected on her claude.ai account. That makes it a personal connector, a tool on her own account that Claude can offer to use for requests she makes in Slack.

1. In a channel, Dana posts:

   `@Claude find a free 30-minute slot on my calendar Thursday afternoon`

2. This is the first time the task calls for one of her connectors, so Claude replies in the thread with a prompt that only Dana can see. It asks whether Claude may use her connectors for this request and lists three choices: **Allow**, **Allow with review** and **Don't allow**.

3. Dana picks **Allow with review**. This starts the work and means that she approves every result before it posts to the channel.

4. Claude reads the calendar with Dana's account access and shows her the slot it found.

5. She approves the slot, and Claude posts it to the thread.

**With a different choice at step 3.** Picking **Allow** would have started the work in auto mode. Claude would use her connectors as the task needed them and would check with her before posting anything that looked sensitive. A result that didn't look sensitive would post directly.

**With a different person at step 1.** Suppose her teammate Marco posts the same sentence in the same channel. Claude never uses Dana's calendar for it, because her connectors serve only requests that she made herself. Claude can instead offer to use the calendar connected on Marco's own claude.ai account.